During onboarding, a plant engineer guessed how long it takes a mill to swap tools. Months later an estimate runs well above another source, and the machinists are being blamed for slow cutting.

The quote-build skill in the Claude for Manufacturing plugin is built to surface this. When a plant value tagged `Basis: assumed` accounts for more of a gap than the variance flag threshold, it is named as a driver of the variance, with that tag shown. The aim is that the estimator sees the plant's own default, not the cutting, is the variance.

The skill illustrates the scale with its own example. A 0.5 min tool change across fourteen tool changes is seven minutes a piece. If the measured value is 0.15 min, that single assumption is most of a 36% gap.